**How to host MCP Apps tools with the Claude Agent SDK for TypeScript**

An MCP Apps tool carries `ui` metadata that points to a `ui://` resource. A host that wants to show it works through these steps.

1. **Find the resource.** Call `mcpServerStatus()` and look at `_meta` on each tool entry. Version 0.3.280 added this field, which holds the tool's MCP Apps `ui` metadata.
2. **Read it.** Use `readMcpResource()`, added in the same release as an alpha API. It reads a `ui://` resource from an MCP server that Claude Code connected.
3. **Handle oversized results.** Version 0.3.287 changed `tool_use_result` for MCP tools: `structuredContent` longer than 1,048,576 JSON characters is left off and `structuredContentOmitted: true` is set. SDK-server tools and MCP Apps tools were exempt from that cap. Version 0.3.295 later left off `structuredContent` over 8,388,608 JSON characters for MCP Apps tools, and a `_meta.ui` with no `ui://` resource stopped lifting the ordinary caps.
4. **Show when a server needs the user.** An elicitation is a question that an MCP server puts to the user. With `CLAUDE_CODE_EMIT_SESSION_STATE_EVENTS=1`, `session_state_changed` events have reported `requires_action` during a waiting elicitation since 0.3.280, as they do for permission prompts. Headless sessions cancel a server's pending form question once the tool call that drew it ends.
5. **Allow for the handshake.** If the session also uses in-process servers made with `createSdkMcpServer`, version 0.3.281 moved their handshake inside the SDK to improve `query()` startup, and `initialize` may wait as long as 250 ms for them.